Launch night for a concert-livestream site is six weeks off. The product manager wants fans to log in with their Claude accounts and asks two things: is it stable enough, and under what terms is it offered?

Signing in with Claude is a Beta Service, meaning prerelease software. Its endpoints, parameters, and behavior can change during the beta, and it might not be suitable for production use. A live event with real fans is production use, so the team should weigh that warning before depending on the feature, and expect that the integration may need updating.

As for terms, the service is provided under the company's agreement with Anthropic, such as the Commercial Terms of Service (`https://www.anthropic.com/legal/commercial-terms`), together with the Service Specific Terms (`https://www.anthropic.com/legal/service-specific-terms`).